A 404 from the Compliance API's Security posture endpoint has several possible explanations when it repeats over consecutive runs for an organization that previously returned a 200. The Security posture page may have been turned off for that organization. Otherwise, the organization might have been deleted, your access to it might have ended, or Security posture or the endpoint might have ended for it. This differs from an organization that the endpoint does not serve, which returns a 404 on every run.